An older tool server that speaks only the deprecated SSE transport of the Model Context Protocol (MCP) keeps working with the Claude Managed Agents beta, because the platform falls back to that transport automatically. Streamable HTTP remains the transport that a server should offer. How the connection is made depends on the server: a remote one exposes an HTTP endpoint, and a private one is reached through MCP tunnels.